Deleting data from Claude Managed Agents (beta) is under your control and happens through the API. Sessions, the running agent instances whose conversation history, sandbox state and outputs are stored server-side, are removed by deleting the session. Files that you uploaded are removed separately, with their own deletion. You can perform either action at any time.